**`run_eval(dataset)`**

`run_eval` is the Python function in Claude Academy's Claude with Amazon Bedrock course that produces an overall performance metric for a prompt. It calls `run_test_case`, which returns a dict containing a "score", on every test case in the dataset. After collecting the results it averages the scores with `mean`, prints the average and returns the results. The average is a concrete metric for tracking prompt performance over time.

```python
from statistics import mean

def run_eval(dataset):
    results = []

    for test_case in dataset:
        result = run_test_case(test_case)
        results.append(result)

    average_score = mean([result["score"] for result in results])
    print(f"Average score: {average_score}")

    return results
```